Crypto tax reports are built from transaction history, so exchanges, wallets and accounts have to be connected or imported. An AI assistant has six tools in this area: `connect_exchange` and `connect_wallet`, then `find_integration`, `get_account_import_url`, `get_import_instructions` and `get_accounts`. They belong to the Summ connector, whose Claude marketplace listing names each of them.